Before first period, an office aide has to photocopy everything for a lesson on the civil rights movement and wants to know how many documents to expect. For social studies, Anthropic's `k12-lesson-plan-creation` skill, included with Claude for Teachers, tells Claude to always include the worksheet, `id: "student_materials"`, alongside `lesson_plan` and `observation_template`. The reason is that social studies inquiry lessons always have written analysis questions. When sources are registered in the lesson's `lesson.json`, Claude also includes `id: "source_packet"`, made of one `from_shared` pull per source plus a one-line "Read these with the worksheet" note. The worksheet opens with the line "*See your Source Packet for Source A and Source B.*" For a lesson with registered sources, the aide can expect four documents: the plan, the observation template, the worksheet and the packet.